Step 4 of the `dsar-response` skill in Anthropic's privacy-legal plugin is exemption analysis for a Data Subject Access Request (DSAR). Claude is told to research the applicable rule first, then identify for each item every exemption that plausibly applies under the regime in scope. Examples given are third-party privacy, privilege, trade secret, security, legal obligation to retain, establishment or defense of legal claims, transactional necessity, backup rotation accommodations and freedom of expression. Each needs a pinpoint cite to the controlling statute, regulation or case. Since exemption scope varies by jurisdiction and regime, Claude must verify currency and flag uncertainty.